Is there a Claude API resource that can only be reached from SDK code and has no terminal equivalent? No. Anthropic's command-line tool makes each API resource available as its own subcommand, so a developer can look for any resource there. That tool is the Anthropic CLI, and the command that starts it is `ant`.